**Decision guide: which AI Adoption skill fits the question**

A person who uses Claude Code and Cowork accumulates a history of sessions. The AI Adoption plugin's two skills, token-doctor and task-profile, both read that history, so the choice between them depends on what the person wants to learn. The capabilities below are those the plugin's marketplace listing describes.

**"Where is my spend going?"** Use token-doctor. It diagnoses Claude Code and Cowork spend by examining per-project health, cache rebuilds, model mix, sub-agent fan-out, marathon share and length distribution, and it delivers the result as a terminal report in a doctor's style.

**"Which of my habits should change?"** Use token-doctor's optional step. The skill can send Haiku subagents, running in parallel, over the top sessions and return habit-level recommendations. This step is optional rather than a fixed part of the diagnosis, and it is aimed at the top sessions specifically.

**"What do I use AI for, how often, and how well does it go?"** Use task-profile. It mines the same sessions that token-doctor analyzes and turns them into a structured task profile recording what the person does with AI, how frequently, and how successfully.

Someone who has both a spending question and a usage question can apply both skills to one set of sessions.